"Who approves sending?" is a single batch of questions in Part 4 of the ip-legal plugin's cold-start interview (anthropics/claude-for-legal). It asks who signs off on four actions: an ordinary DMCA takedown, which it notes is often delegated to counsel or brand protection; a soft letter; a cease-and-desist; and filing suit, for which it suggests the GC (general counsel), the CEO or a business sponsor. The answers feed /cd and /takedown and are recorded in `## Enforcement posture` using the approval table in the template.